**Matter workspaces in the Privacy Counsel Plugin: purpose and layout**

The privacy-legal plugin, also called the Privacy Counsel Plugin, in Anthropic's claude-for-legal GitHub repository includes a skill named matter-workspace. A matter workspace holds the context of one client or engagement apart from every other. The skill is written for practitioners in private practice who serve several clients, whether they work solo, in a small firm or in a large firm. It describes itself as a thin file-management layer whose job is to keep context from one matter from leaking into another.

Everything the skill manages sits in one directory tree. A slug is the short name of a matter's folder.

```
~/.claude/plugins/config/claude-for-legal/privacy-legal/
├── CLAUDE.md
└── matters/
    ├── <slug>/
    │   ├── matter.md
    │   ├── history.md
    │   ├── notes.md
    │   └── outputs/
    └── _archived/
        └── <slug>/
```

At the top, `CLAUDE.md` is the practice-level profile. Open matters each get a folder at `matters/<slug>/`, while closed ones are kept at `matters/_archived/<slug>/`, where they can be read but are not active.

Inside a matter folder, `matter.md` records the client, counterparty, matter type, key facts and overrides. The file `history.md` is a dated log of events, decisions, drafts and reviews, and `notes.md` takes free-form working notes. An `outputs/` subfolder for skill outputs on that matter is optional.

No separate state file tracks which matter is in use. The single source of truth is the `Active matter:` line under the `## Matter workspaces` heading in the practice-level `CLAUDE.md`. The `switch` subcommand rewrites that line, and the `none` subcommand sets it to `none — practice-level context only`.